**Worked Example: Matching Requests to Tools in Read and Write Apple Notes**

A Mac user keeps recipes and shopping lists in the Notes app and adds Read and Write Apple Notes to Claude. This extension, found in the Claude marketplace on claude.com, connects Claude to the macOS Notes app so that it can list, read, create and update notes. It supplies four tools, which are named operations available to Claude. The steps below pair each request with the tool whose name fits it.

1. The user asks, "Which notes do I have?" This is a listing task, and the matching tool is `list_notes`.
2. Next comes, "Show me what my soup recipe says." Reading the text of a note corresponds to `get_note_content`.
3. The user then says, "Start a new note for Saturday's shopping." Creating a note corresponds to `add_note`.
4. Finally, the user asks, "Change the shopping note so that it includes onions." Revising a note that already exists corresponds to `update_note_content`.

These four requests cover the full tool list. Two of the tools, `list_notes` and `get_note_content`, are named for looking at notes, and the other two, `add_note` and `update_note_content`, are named for writing them, which mirrors the "Read and Write" in the title.

The user might assume from the name that Apple stands behind the extension. That is not the case: although it operates on Apple's Notes app, the extension is not affiliated with Apple Inc., and Apple Inc. does not endorse it.